An engineer at a bicycle-courier payroll app has freed space on a full disk and reaches for the nearest terminal, the same one she used for API calls, to bring the stack back.

That terminal needs preparing before any Compose command for self-hosted Claude Managed Agents:

```bash
unset ANTHROPIC_BASE_URL ANTHROPIC_API_KEY ANTHROPIC_AUTH_TOKEN
export COMPOSE_FILE=docker-compose.yml:docker-compose.egress.yml
```

Without the `unset`, Docker Compose passes those three values to the server, which uses them for model calls. The `COMPOSE_FILE` line is an example and applies when the stack uses extra Compose files. It must list every file, including `docker-compose.yml` and any `docker-compose.override.yml`. The third preparation applies to stacks with a custom project name, which must be exported as `COMPOSE_PROJECT_NAME`.

She can then run `docker compose restart postgres` and `docker compose up -d` from the Compose directory.